Marcus manages advertising for a furniture retailer. He has a folder of downloaded reports from TikTok Ads Manager, and he is wary of any tool that might alter a running campaign without his say.

The TikTok Ads Skills by PaidSync.ai plugin in the Claude marketplace gives him two ways to work. He can use his TikTok Ads Manager exports, which are the reports he already has, or he can work live through the PaidSync connector that comes bundled with the plugin. On the question of control, the plugin's listing states that "the skills ask for your approval before any change." That assurance is the listing's own claim. Marcus can begin with his exported files and move to the live connector afterwards, expecting, according to the listing, an approval request ahead of each change.